**Exact JSON for allowing nested user namespaces in the Claude Code sandbox?**

Put this in `~/.claude/settings.json` or in your organization's managed settings:

```json
{
  "sandbox": {
    "enabled": true,
    "allowNestedUserNamespaces": true
  }
}
```

The key applies on Linux and WSL2 and requires Claude Code v2.1.305 or later. With it on, sandboxed commands can create the user namespaces that Chromium's and Electron's sandbox, a nested bubblewrap, and `unshare` depend on. A project's `.claude/settings.json` or `.claude/settings.local.json` can't enable it, and it is ignored when `CLAUDE_CODE_SUBPROCESS_ENV_SCRUB` is `1`.

This configuration loosens Bash sandboxing: code launched by a sandboxed command can wind up running outside the sandbox.